**Worked example: April sends on two chains within an amount range**

A user of the TRES Finance plugin for Claude Code asks for a link to sends on Ethereum and Bitcoin during April 2026, limited to amounts from 100 to 500 of one asset. The tres-ledger-link skill, which builds Transactions-tab URLs for the TRES Finance ledger, leads to these parameters.

*Dates.* `fromDate` and `toDate` are UTC dates written as `YYYY-MM-DD`. An arbitrary range calls for the `dateType` value `Custom date`. The other values are `Month to date`, `Year to date`, `Last 30 days`, `Last month`, `Before this month`, `All time`, `Year` and `Quarters`. Had the user wanted `Last 30 days`, the default, `dateType` would be dropped; with `dateType=All%20time`, both dates are ignored and left out.

*Casing.* Platform names are lowercased, so the link uses `ethereum` and `bitcoin` instead of the uppercase enum, as `filterByBookmark` does with bookmark types. The `actions` filter takes financial action enum names such as `SEND` or `RECEIVE`. Likewise `activities` uses uppercase tag IDs such as `SPAM` or `STAKING` (or `no-label`), and `assetClasses` uses enum IDs such as `CRYPTO`, `FIAT` or `NFT`.

*Amount.* `amountBetween` has the form `<min>,<max>` and pairs with `amountAsset`, a single asset ID. Either side may be empty, but the comma stays: `100,` means at least 100 and `,500` means at most 500.

*Encoding.* Spaces become `%20`. The comma between the two platforms is literal because it divides array items; a comma within one value would be encoded.

```
https://<org-subdomain>.tres.finance/ledger?fromDate=2026-04-01&toDate=2026-04-30&dateType=Custom%20date&platforms=ethereum,bitcoin&actions=SEND&amountBetween=100,500&amountAsset=<asset-id>
```